"Prompt engineering techniques" comes directly after the prompt evaluation module in the Claude Academy course "Claude with Google Cloud's Vertex AI." It opens with a lesson called "Prompt engineering" and continues with four more: Being clear and direct, Being specific, Structure with XML tags, and Providing examples. A quiz on prompt engineering techniques ends the module.